Aisha, a data engineer at a furniture retailer, runs her first ticket search and gets back nothing except identifiers, with no titles. She also isn't sure how to ask for history and display names together.

The `jira-api` skill in Anthropic's anthropics/claude-tag-plugins repository describes the POST body of Jira Cloud's `/rest/api/3/search/jql`. It accepts `jql`, `fields`, `maxResults`, `nextPageToken`, `expand`, `properties`, `fieldsByKeys` and `reconcileIssues`. Three rules matter to Aisha. The `fields` array defaults to `id` only, which explains her bare results, so it should always be passed. The `expand` value is a comma-delimited string and not an array. The `jql` value, the search query written in JQL, must be bounded, meaning it has at least one filter clause.

```json
{"jql":"...","fields":["summary","labels"],"maxResults":50,"expand":"changelog,names"}
```

She replaces `...` with her bounded query.